**Q: My output preference is set to "Best for skill." For tax-prep that means the HTML page, doesn't it?**

It does. When the owner's stored output preference is "Best for skill," the tax-prep skill in Anthropic's small-business plugin uses the visual artifact, which is the accountant packet's cover rendered as an HTML page in the house style. The skill gives its reason directly: this output is a review page for the owner before it goes to the accountant. The visual artifact is also the skill's default format, so this setting produces the same page, with the estimate, its due date, the assumptions table and the accountant checklist.